Journeys is one of the key feature areas of the Attentive MCP server, which connects an Attentive account to Claude and other AI assistants. Users can build automated journeys from templates or from supported triggers. They can add and edit steps and branches within a journey, and they can publish, pause or archive journeys. Availability depends on the Attentive account and its enabled capabilities.